To learn whether a Claude model has vision, a developer looks for the Models API capability named `image_input`. Adaptive thinking is nested deeper, under `thinking.types.adaptive`. Support for structured outputs and for context management is listed under `structured_outputs` and `context_management`. All four entries hang off the model object's `capabilities` field and finish in `supported`. This Anthropic Python SDK snippet collects them after confirming that `capabilities` is not `None`:

```python
m = client.models.retrieve("claude-opus-4-8")
if caps := m.capabilities:
    vision = caps.image_input.supported
    adaptive = caps.thinking.types.adaptive.supported
    structured = caps.structured_outputs.supported
    context_mgmt = caps.context_management.supported
```